**A log that went quiet during delegated work**

Rosa runs Claude Code from a nightly automation job with the `-p` flag, the short form of `--print`, and stores the messages it emits. On an early version, she could not see what happened whenever Claude handed work to a sub-task. After an update, extra messages appeared, and she needed to tell them apart from the main conversation.

Claude Code 1.0.17, released on June 9, 2025, began emitting messages from sub-tasks in `-p` mode. The property to look for is:

```
parent_tool_use_id
```

Rosa updates her log parser to check that property on each message. It lets her identify the sub-task messages, so she can indent them in her nightly report or filter them out when she wants only the main thread.